# How to Research a Regional Medicare Policy with the CMS Coverage Connector

This walkthrough uses the CMS Coverage MCP connector's tools as listed in the tool reference of the Prior Authorization Review Skill (anthropics/healthcare on GitHub). It shows one workable order for finding a Local Coverage Determination (LCD), which is a regional policy issued by a Medicare Administrative Contractor.

1. **Get a valid state code.** Call `cms_states`, which lists the state codes that the other CMS tools accept.
2. **Identify the contractor.** `cms_contractors` lists the Medicare Administrative Contractors with their jurisdictions. Narrow the list by state or by contract type.
3. **Search the regional policies.** Run `cms_search_lcds`, filtering by the state or the contractor found in the earlier steps.
4. **Read the policy in full.** `cms_lcd_details` retrieves the policy text along with HCPC codes, ICD-10 codes and related documents.
5. **Find the billing guidance.** Articles are billing and coding guidance documents related to LCDs, and `cms_search_articles` locates them. Follow with `cms_article_details` for the complete article, including codes, modifiers, bill types and revenue codes.
6. **Look for recent changes.** `cms_whats_new` finds coverage determinations that were recently updated or newly published. Its window is the last 30 days by default.

Any recommendation that the skill produces is a draft, and the payer organization remains fully responsible for the final authorization decision.